**The compliance settings data source in the Anthropic Terraform provider**

The Anthropic Terraform provider manages an Anthropic organization and its Claude Managed Agents resources as code. It is published from the GitHub repository anthropics/terraform-provider-anthropic and is in public beta, so its README warns that breaking changes may require updates to a configuration. One of its data sources, `anthropic_compliance_settings`, answers a single question: whether the Compliance API is turned on for the organization.

The schema is small. At the top level there is exactly one attribute, `state`, which is read-only and has the type Attributes. That type label marks an attribute with a nested schema of its own. The reference page describes `state` with the sentence "Whether the Compliance API is enabled for this organization." No required arguments and no optional arguments appear in the documented schema, whose only category is Read-Only.

One level down, `state` holds two nested attributes, and both are read-only as well:

```
state
state.disabled
state.enabled
```

Each of `state.disabled` and `state.enabled` is itself of type Attributes, so neither is documented as a boolean or a string. The reference page gives each one a nested schema heading, and neither heading has any fields listed beneath it. The documented structure therefore ends at these two names.

Terraform installs the provider from the Terraform Registry when `terraform init` runs on a configuration that uses `source = "anthropics/anthropic"`. The Registry has a reference page for every resource and data source in the provider.